**Q: I run a small Instagram account and I'm tired of hopping between apps. If I add Saypage to Claude, how much of my account can I handle just by chatting?**

According to its listing in the Claude marketplace, the Saypage plugin lets you manage three things from the conversation: your Instagram comments, your posts and your insights. The listing also covers writing, and it names four kinds of content: Reels, captions, carousels and weekly content calendars. Several of these jobs have a matching skill in the plugin. Comments go with `comment-replies`, captions with `instagram-caption`, carousels with `carousel-post`, and the weekly plan with `content-calendar`.